The lbo-model skill is part of the model-builder agent plugin in Anthropic's GitHub repository anthropics/financial-services. It is meant for completing LBO (Leveraged Buyout) model templates in Excel, whether the model is for a private equity transaction, for deal materials, or for an investment committee presentation. According to its description, the skill does three jobs: it fills in formulas, validates the calculations, and applies professional formatting standards that adapt to any template structure. Its instructions live in the file `plugins/agent-plugins/model-builder/skills/lbo-model/SKILL.md`.